**Quick one: on Claude Haiku 5.5, where is a `thinking` block valid once the model has produced it?**

In two places: the account that generated the block, and any account linked to that one. It doesn't work anywhere else.

A thinking block is a content block with the type `thinking`. Claude Haiku 5.5 has adaptive thinking on by default, meaning that the model determines when and how much to think, so a response can start with these blocks even if your request never mentions thinking. The account tie becomes relevant only when you save a conversation and replay it through a different account. In that case, replay it through the account that produced it.